**`notifications/events/list_changed` in MCP Events**

`notifications/events/list_changed` is the only notification of the Model Context Protocol (MCP) Events extension that rides on `subscriptions/listen`. SEP-3415 (created 2026-10-05, Final) places it there because it has no per-subscription state. Pushed event occurrences take a different path: each push subscription has its own arguments, cursor and termination error, so it uses a dedicated `events/stream` request.